The prefix check on Claude Opus 5.6 can block a conversation that is already under way if its history contains an edit, or if migration itself demands one, for instance a changed tool definition. The check compares `system`, `tools`, and earlier messages when a thinking block is resent. Where it would fail, a developer has two routes: let the conversation finish on its current model without the migration changes, or have the Claude API drop the thinking blocks that fail.